Whether a Claude Enterprise member is unlimited or confined to their plan's included usage cannot be settled from a configured spend limit whose `amount` is `null`. On such a row, `null` indicates just the absence of a numeric limit. The member's effective row settles it: there `null` means unlimited and `"0"` means included usage only. In the Spend Limits API, `GET /v1/organizations/spend_limits/effective` lists effective rows, while `GET /v1/organizations/spend_limits/{spend_limit_id}` fetches the configured row that a `spend_limit_id` field referenced. Each read uses an Enterprise Admin API key with `read:spend_limits`.